**Q: The TRES code for the Revaluation Report is `REVALUATION`, isn't it?**

No, it is `REEVALUATION`. That report is one of eight that the `tres-report-create` skill in the TRES Finance plugin for Claude Code lists under `entitiesType` (report category) ASSETS:

| Report | exportFormat |
|---|---|
| Asset Balances | RAW_BALANCES |
| Asset Balances V2 | RAW_BALANCES_V2 |
| Asset Balances - Archives | ARCHIVED_BALANCES |
| Balance Trends | BALANCE_TRENDS |
| Wallet Balances | INTERNAL_ACCOUNTS_BALANCES |
| Cost Basis Stack Per Asset | COST_BASIS_STACK_PER_ASSET |
| Asset Fiat Values | DAILY_ASSET_PRICING |
| Revaluation Report | REEVALUATION |

Asset Balances - Archives needs special handling: it requires an existing commit snapshot for the target date, and it stays pending if none exists.